"Will Claude take action without asking me?" The answer for a Claude Enterprise user depends on where the action happens. Work on files and code within Claude's cloud workspace proceeds independently, while most actions beyond that workspace wait for the user's approval. The organization controls whether a user may alter this arrangement. These are the defaults of unified Claude, in which chat and Cowork are one experience.